# Briefing: prefixes and suffixes in Zoom Rooms granular scopes

**Subject.** The Zoom plugin in Anthropic's knowledge-work-plugins repository ships an OAuth skill with a granular-scopes reference. It maps Zoom API endpoints to OAuth scopes shaped as `product:action:resource`. An `:admin` or `:master` suffix is optional in that shape, and endpoints differ in which forms they list. The first segment identifies the product: Zoom Revenue Accelerator scopes start with `zra:`, while endpoints filed under Zoom Rooms use `zoom_rooms:`, `visitor_management:` and `workspace:`.

**Admin form alone.** The Room Apps group has one endpoint, Config Zoom Room Controller Apps, and its required scope is `zoom_rooms:write:zoom_apps:admin`.

**Plain and admin forms.** All six Visitor Management endpoints offer both. The plain forms are:

| Operation | Scope |
|---|---|
| Get a list of visitors by location | `visitor_management:read:list_invitations` |
| Invitation details by invitationID | `visitor_management:read:invitation_details` |
| Send an invitation | `visitor_management:write:invitation` |
| Update an invitation | `visitor_management:update:invitation` |
| Delete an Invitation | `visitor_management:delete:invitation` |
| Check in a visitor | `visitor_management:write:check_in` |

Appending `:admin` to any of these gives the second listed scope.

**Admin and master forms.** Within Workspaces, `:master` is rare and appears on just two endpoints. Update workspace settings pairs `workspace:update:setting:admin` with `workspace:update:setting:master`. List workspace reservation questionnaires pairs `workspace:read:reservation:admin` with `workspace:read:reservation:master`.